**Q: Am I right that the social-content-engine skill in Anthropic's Small Business plugin creates a HubSpot campaign first and then ties the posts to it by ID?**

You are. The social-content-engine skill creates the campaign with a request like this:

```
POST /marketing/v3/campaigns
{
  "name": "Summer Sale 2026 — Social",
  "startDate": "2026-06-01",
  "endDate":   "2026-06-30",
  "currencyCode": "<Currency from the Business context block, e.g. AUD>",
  "utm": {
    "source": "social",
    "medium": "owned",
    "campaign": "summer-sale-2026"
  }
}
```

The body carries a name, start and end dates, a `currencyCode` taken from the Business context block, and a `utm` object with source, medium and campaign. HubSpot's response includes an `id`, which Claude is told to save so that social posts can be associated with the campaign through their `campaignId` field.